A help desk product logs Claude's reasoning for each ticket. Its developer notices that about half of the Claude API responses have no thinking block, the content block that carries reasoning. Password reset questions never have one, while billing disputes usually do.

The most likely cause is adaptive thinking, under which Claude skips thinking on requests that it can answer directly. For a simple ticket, a missing block means Claude didn't need to think.

If some of those tickets did need more reasoning, the developer should raise the effort setting for them, then check whether the answers improve. No effort level guarantees a thinking block, though, so even the highest setting can produce a response without one. The logging code has to accept such responses, picking blocks by `type` and recording reasoning only when a `thinking` block is present.